**Five mistaken assumptions about CMEK on Claude Platform**

A customer-managed encryption key (CMEK) is set up through the Admin API in three calls: create an external key, validate it, and attach it to a workspace. Each assumption below leads a setup astray.

**"The create call generates the encryption key."** It registers a key that already exists. You make the key in AWS KMS, Google Cloud KMS, or Azure Key Vault beforehand, and you keep the values that the setup steps tell you to copy, because the call needs them.

**"Attaching the key brings the workspace's older data under it."** Data already in the workspace stays under Anthropic's key. A new workspace is therefore the ideal target, and whichever workspace you pick must be one that retains data.

**"A trial attachment can be reversed."** Attachment is permanent. Deleting the key is no way out either, since Anthropic can't recover the data a deleted key protected.

**"My usual API key is the credential for this."** These calls need an access token carrying the `org:admin` scope, placed in the `ANTHROPIC_AUTH_TOKEN` environment variable, where a plain `anthropic.Anthropic()` client in the Python SDK finds it. Setting the token is half the job. `ANTHROPIC_API_KEY` also has to be unset, because the SDK and the `ant` CLI choose the API key when they see both variables.

**"The same three calls apply wherever we use Claude."** They describe the procedure for Claude Platform. Claude Enterprise, Claude Platform on AWS, and Claude Models on Google Cloud (Anthropic managed) are handled differently: an organization on one of them follows the CMEK setup steps for that platform.